Memory stores in the beta Bedrock API of the Claude Platform live under `/anthropic/v1/memory_stores`. On that collection, `POST` creates a store and `GET` lists stores. On a single store's path, `GET` retrieves it, `POST` updates it and `DELETE` deletes it, and a `POST` to the `/archive` suffix archives it.

```
POST   /anthropic/v1/memory_stores
GET    /anthropic/v1/memory_stores
GET    /anthropic/v1/memory_stores/{memory_store_id}
POST   /anthropic/v1/memory_stores/{memory_store_id}
DELETE /anthropic/v1/memory_stores/{memory_store_id}
POST   /anthropic/v1/memory_stores/{memory_store_id}/archive
```